Old and new credentials are meant to overlap on a Claude Enterprise MCP tunnel, which can carry several connect tokens and several certificate authorities (CAs) at once. Use that overlap: get the replacement deployed, and withdraw the previous credential only afterward. Withdrawal is a job for an Owner or Primary Owner, who opens the tunnel's page from https://claude.ai/admin-settings/tunnels (**Organization settings > Tunnels**). Each token and each CA there has a three-dot menu containing **Revoke**.